# Comparison: what each tool does in outreach-composer

Outreach-composer, the skill in Anthropic's small-business plugin that writes prospect emails in the owner's voice, gives each tool a distinct job. A connector is the link through which Claude works with an outside tool.

| Tool | Role | When it is absent |
|---|---|---|
| Mail connector | Queues approved sends | The skill runs draft-only |
| Mailchimp | Stores approved sequences as campaign content | Nothing is saved there |
| HubSpot | Logs every touch | Without a CRM, the record is kept in a file |

**Mail versus draft-only.** Lacking a mail connector, Claude is told to format the copy for pasting anywhere. The skill counts that result as complete, since many owners like sending from their own client.

**Mailchimp versus mail.** Mailchimp cannot send on the skill's behalf, and the owner schedules and presses send there. According to the skill, Mailchimp's campaign planner refuses single campaigns and produces only multi-channel plans of email plus SMS plus social. A one-off email is therefore written in the owner's voice and saved as content, and a refusal is not reported as a failure. The audience list counts as unavailable unless a call actually returns it, so recipients come from the CRM or the owner's own file.

**HubSpot versus a file.** A HubSpot log records what was sent, when, to whom, and where it sits in the sequence. The file lets the next run know who has already been contacted. The skill calls sending someone the same opener twice a visible, avoidable mistake.

**Unlisted tools.** For a tool that isn't connected or listed, Claude is to offer `build-connector`, which checks the connector directory first, otherwise connects through Zapier, and never hand-builds against a raw API. The new tool becomes an optional connector under the same approval gates.